The AWS account ID `804820989669` is the Anthropic account named in setup files from the Claude Console. When you review access to your Enterprise Frontier Safeguards bucket on Claude Platform on AWS (a beta offering), the account in your setup file is the expected origin of each `AssumeRole` call into the IAM roles made during setup. The bucket's own region doesn't decide where you look: these calls are checked in `us-east-2`, in AWS CloudTrail's **Event history**.